**A stable tunnel address for $8 per month**

A Zoom App developer who wants a tunnel URL that stays the same, such as `https://myapp.ngrok.io`, will not get one from free ngrok, where each restart produces a new address and means updating four places in Zoom Marketplace. For a stable subdomain, the Zoom plugin's Zoom Apps SDK Debugging Guide points to the paid ngrok plan, priced in that guide at $8 a month.